An email-sorting product requires Claude to call a labeling tool for each incoming message. The developer also wants a debug panel that shows the reasoning behind each label, and the panel stays blank.

This is how forced tool use behaves in the Claude API. Forced tool use means a `tool_choice` of `any` or `tool`. Combined with adaptive thinking, where Claude thinks when the request calls for it, the request works, but the response opens directly with the tool call and includes no thinking block.

There is also a model condition: models that don't support forced tool use reject it on every request, so switching the product to such a model turns these calls into failures. If the call alone matters and the model supports forcing, the setup is fine. If Claude should be able to reason first, `tool_choice` has to be `auto`, with the prompt saying when to label.